Once a week by default, users of the IP Legal plugin from the Claude marketplace can have a ranked report of intellectual property (IP) deadlines posted to a channel they have configured. The report is built by reading the IP portfolio register and working out which items are due. The scheduled agent that carries out these steps is `ip-renewal-watcher`.